Availability of interleaved thinking, the feature that lets Claude think after tool results, is stable on seven platforms:

- Claude API
- Amazon Bedrock
- Amazon Bedrock (bedrock-runtime)
- Claude Platform on AWS
- Claude Models on Google Cloud (Anthropic managed)
- Claude Models on Google Cloud (Google managed)
- Microsoft Foundry

On each one, Claude Opus 4.5 and Claude Haiku 4.5 still require the deprecated extended thinking and the beta.